Claude Motion counts toward a plan's usage limits in the same way as the rest of a user's work with Claude. The amount used varies with the animation: longer or more complex ones consume more of the limit than a typical message does. Claude Motion is the short-animation feature offered in beta on Team and Enterprise plans.